A university teaching assistant was writing setup instructions for students who would work on Kotlin assignments in Claude Code. She needed to state precisely what each student had to put on a laptop before the language features would work.

The Kotlin LSP plugin for Claude Code depends on a command-line tool, the Kotlin LSP CLI, which has to be installed first. The plugin's marketplace listing gives the command:

```
brew install JetBrains/utils/kotlin-lsp
```

There is one prerequisite: the CLI requires Java 17+, meaning version 17 or any later version. A student whose laptop has an older Java does not meet the requirement.

Her handout ended up with two steps in order. Students confirm that they have Java 17 or later, then run the `brew install` command exactly as written above.